A marketing producer uploads large product videos to Zoom Clips and tidies up stale comments and old collaborators. When a teammate leaves, she is asked to hand that person's clips to a new owner and wonders whether her app's permission allows it.

Her app holds `clips:write`. In the classic OAuth scope list kept by the Zoom plugin (anthropics/knowledge-work-plugins), that scope covers Upload clip file, Upload clip multipart files, and Initiate and complete the multipart file upload for a clip. It also covers Delete a clip, which is a soft delete, along with Delete a comment and Remove the collaborator from a clip. Changing ownership is not on that list. Transfer clips owner appears under `clips:write:admin`, which includes all the same APIs plus that one, so the handover requires requesting `clips:write:admin`.